June 20, 2024 was the availability date for two things at once, a model and a feature. The evaluation output in the Claude Cookbook's retrieval augmented generation (RAG) guide, published July 2, 2024, identifies the model that arrived that day as Claude 3.5 Sonnet and the feature as Artifacts.